**VPC Service Controls ingress rule for the Claude Tag BigQuery connector**

The ingress rule that lets the Claude Tag BigQuery connector cross a VPC Service Controls perimeter has three settings:

- Identity: the service account created for Claude.
- Source: any source, meaning an access level of `*`.
- Target: the BigQuery API (`bigquery.googleapis.com`) on the project inside the perimeter.

Ask Claude to rerun the query that failed; it returns results when the rule works. With this rule in place, the perimeter does not stop a leaked key, because a request authenticated with any of the account's valid keys passes from any source.